Once an `anthropic_access` or `cmek_preserve` event has been committed, a customer can test mathematically whether it was later deleted or edited. Anthropic makes this possible by placing each organization's Access Transparency events in a signed Merkle tree that grows only by appending. That structure is the transparency log, a beta part of Access Transparency on Claude Platform, available to eligible customers and served by the Compliance API. The check applies to events from the moment they were committed to that organization's log.